Claude Mythos 5.2 fast mode works in Messages API requests with no need for the `fast-mode-2026-02-01` beta header. On the Claude API, it is priced like fast mode for Claude Fable 5.2: $16 USD per million input tokens and $80 USD per million output tokens. The "Availability of fast mode" list names each platform where `claude-mythos-5-2` has the feature.